Starting translation in Anthropic's Claude Code Migration Kit depends on two things already being true: the stress test of the rules has been signed off, and the file `migration/manifest.tsv`, generated by the closing action of prompt 01, is present. Claude checks for the manifest and then kicks off the work, using `scripts/queue_runner.mjs` as the queue. The `code-migration` skill names the prompt for this phase as `prompts/04-translation-kickoff.md`.